**Q: Which modules hold the worker class, the tool decorator and the built-in toolset in the Anthropic Python SDK? Are they all top-level?**

Only some are. A Claude Managed Agents worker that serves custom tools in a self-hosted sandbox (beta) pulls four names from three places:

```python
from anthropic import AsyncAnthropic, beta_async_tool
from anthropic.lib.environments import EnvironmentWorker
from anthropic.lib.tools.agent_toolset import beta_agent_toolset_20260401
```

The async client `AsyncAnthropic` and the decorator `beta_async_tool`, which you place on the async function implementing your tool, come straight from `anthropic`. The worker class `EnvironmentWorker` is under `anthropic.lib.environments`. The built-in toolset, `beta_agent_toolset_20260401`, is under `anthropic.lib.tools.agent_toolset`, and you pass it through the worker's `tools` factory alongside your custom tool.